**Classifiers in Claude Approvals and author text**

A classifier in Claude Approvals gives an answer that a policy's conditions can read when working out what a GitHub pull request needs. Approvals applies your classifier definitions and the policy files from the repository's default branch. That doesn't make the answer immune to influence: text written by the pull request's author can steer what a classifier answers, and a steered answer can lower what the pull request needs.